**Where Microsoft 365 tokens are handled for Claude Desktop**

*Quick one: where do the sign-in tokens get handled when Claude Desktop on third-party inference connects to Microsoft 365?*

Each of the two connectors handles them in a different place. The remote connector, the service Anthropic hosts, performs an on-behalf-of token exchange inside Anthropic's infrastructure. The local connector, which is part of the desktop app, acquires its tokens on the user's device and stores them there, so no tokens pass through Anthropic's infrastructure. This difference has a practical effect: the remote connector's server-side exchange carries no device identity, which is why it can't support device-based Conditional Access.